`client.beta.agents.create` is the Python SDK call that makes a dedicated specialist for a multiagent session in Claude Managed Agents (beta). A specialist is an ordinary agent with its own `name`, `description`, `model`, `system` prompt and `tools`. Create it before the coordinator, the agent that delegates work, because the coordinator's `multiagent` roster refers to the specialist by its `.id`.

```python
reviewer = client.beta.agents.create(
    name="Concurrency reviewer",
    description="Read-only reviewer for race conditions and deadlocks.",
    model="claude-sonnet-5-6",
    system="Review only the files you are pointed at.",
    tools=[{"type": "agent_toolset_20260401", "default_config": {"enabled": False, "permission_policy": {"type": "auto"}},
            "configs": [{"name": n, "enabled": True} for n in ("read", "glob", "grep")]}],
)
# reviewer.id is then listed in the coordinator's predefined_agents
```